**Q: I want to protect an LLM endpoint, and `add-ai-protection` in the Arcjet plugin sounds like exactly the skill for it. Is that the one I should pick?**

The name fits, but it isn't the one to choose. In the Arcjet plugin for Claude, `add-ai-protection` is deprecated, and the marketplace listing says to use the `arcjet` skill instead. The listing describes `add-ai-protection` as adding security protection to AI/LLM endpoints and to non-HTTP code paths, with three specific features: prompt injection detection, PII blocking and token budget rate limiting. Its replacement, the `arcjet` skill, covers rate limiting and prompt injection among other protections, and it applies to HTTP routes, AI agent tool calls, MCP servers, background jobs and queue workers.